# Troubleshooting quick access to Claude for iOS

These checks cover setup problems when adding Claude for iOS to system shortcuts.

## The setup steps don't match the device

Check the iOS version first. Adding Claude for iOS to the Lock Screen, the Control Center, or the Action button is available on iOS 18 and above, and that condition applies to each of the three locations.

## "Open Claude" is hard to find in the Action button settings

The item sits under "Controls," and reaching it takes a swipe. Follow the full path in order:

1. Open the Settings app.
2. Go into the "Action Button" settings.
3. Swipe until "Controls" appears.
4. Click "Choose a Control..."
5. Scroll to "Open Claude."
6. Click back into Settings.

If you have not seen "Choose a Control..." yet, keep swiping until you arrive at "Controls."

## The Action button is set up, but Claude doesn't open

Check the gesture. After the "Open Claude" control has been chosen, the Action button works as Hold to Open, which means you hold the button to access Claude for iOS.

## It is unclear where the shortcut goes on the Lock Screen

While customizing the Lock Screen, look at the bottom of the screen for two circular slots. The "Open Claude" shortcut belongs in either of them. Click an empty area on the slot you prefer, then scroll to add "Open Claude."